**`TUNNEL_DOMAIN` and `TUNNEL_ID` on added MCP tunnel hosts (own certificate)**

`TUNNEL_DOMAIN` and `TUNNEL_ID` are the `.env` values that hold a Claude Enterprise MCP tunnel's domain and ID on Docker Compose. An added host, one beyond the install's first host, still takes calls while either is wrong, and it fails them. With your own server certificate, correct `.env` on each such host and store a connect token there if the ID is new. Afterward, apply the change on each host whose `.env` or token changed, one at a time. Research preview tunnels need release 3.0.0 or later.